**Q: I'm new to writing paging rules. How does the oncall-kit example lay them out, and what kinds of exceptions does it show?**

The fictional examples/run1-webshop/ONCALL.md in anthropics/oncall-kit uses a table with four columns: the signal, the threshold to page at, how long the condition must be sustained, and when it is exempt. Checkout error rate, for instance, pages above 2% sustained for more than 5 minutes. Inside a posted deploy window it is logged and watched instead, but it pages anyway above 5% or beyond 15 minutes. For card declines, when the processor's status feed already declares an incident, the rule is to post to the existing thread rather than page. Webhook relay queue age is exempt during the nightly import window, 02:00–03:00 UTC. All of these values are invented.